Someone logging incoming Claude Managed Agents webhooks for the first time will see four keys at the outermost level of the JSON body. One contains the string `"event"` and is named `type`. Another carries an identifier for the event, under the name `id`. A timestamp like `"2026-03-18T14:05:22Z"` sits in `created_at`. The last is an object called `data`, where the specific event type and the resource IDs appear. Together these four keys make up the payload envelope. The payload is thin, so the resource's current state has to be fetched separately.